The procurement manager at a mid-sized firm gets two requests in one week: the legal team wants Harvey and the engineers want Cursor. The company has already committed to a level of spending with Anthropic, and he asks whether that commitment can pay for any of it.

Through the Claude Marketplace, part of it can. Anthropic's announcement of September 23, 2026 says that customers can use a portion of their committed Anthropic spend on Claude-powered software. The marketplace calls this category agents and products. Anthropic named CrowdStrike, Cursor, Harvey, Legora, Lovable and Snowflake as examples of companies that sell such software there.

The wording is "a portion" of committed spend, so he should not assume that the whole commitment can be redirected. Sellers reach this category by applying to list a Claude-powered agent or product on the marketplace.